# Mentoring notes: first questions about multi-agent setups in Claude Managed Agents

*A new engineer talks with a colleague before building on Claude Managed Agents.*

**New engineer:** Is multiagent orchestration, where one agent coordinates with others in a session, generally available?

**Colleague:** No. Whichever model you pick, it's in beta, and your requests must carry the beta header `managed-agents-2026-04-01`.

**New engineer:** Does it matter where we call it from?

**Colleague:** It does. The Claude API, Claude Platform on AWS and Claude Models on Google Cloud (Anthropic managed) offer the beta for all models. Amazon Bedrock has the beta as well, with a restriction: the `multiagent` block there takes `coordinator` as its only type. That rules out `multiagent_20261001` and advisor models on Bedrock.

**New engineer:** What separates those two types?

**Colleague:** Either one lets an agent delegate to subagents you list and consult an advisor, which is a model it asks for strategic guidance mid-turn. The API accepts both. A `coordinator` agent has two gaps: it can't start workflow runs, where a program it writes runs many agents in the background, and it can't define subagents of its own. If you need either ability, use `multiagent_20261001`.

**New engineer:** I planned to let our test-writing subagent ask the advisor for help.

**Colleague:** That won't work. Consulting the advisor is reserved for the session's primary thread, and subagents have no route to it.

**New engineer:** Could the primary agent message the advisor like any other agent?

**Colleague:** Not with the subagent tools. The advisor isn't a subagent, so `list_agents` leaves it out, and `send_to_agent`, the tool for follow-up messages to a subagent, can't deliver anything to it.